**Agent permissions for Claude Managed Agents on Claude Platform on AWS**

*First time writing a policy for Managed Agents. What are the actions for `/v1/agents`, and is there a special one for version history?*

Versions need no special action. On Claude Platform on AWS, `aws-external-anthropic:GetAgent` authorizes both `GET /v1/agents/{id}` and `GET /v1/agents/{id}/versions`. The other Claude Managed Agents agent routes each have their own IAM action with the same prefix:

- `POST /v1/agents` requires `CreateAgent`.
- `GET /v1/agents` requires `ListAgents`.
- `POST /v1/agents/{id}` requires `UpdateAgent`.
- `POST /v1/agents/{id}/archive` requires `ArchiveAgent`.

Each action also authorizes requests that carry the `anthropic-beta` header, so beta variants need no extra grant. CloudTrail classifies all of these agent actions as Data events (data-plane operations).